**I trim old messages off my chat history and the remaining turns have thinking blocks that no longer validate. How do I keep sending those turns?**

You have two options on Claude models with preserved thinking, such as Claude Fable 5.1. Both cover turns left after a cut, after a summary your code wrote, or after a pause following compaction at a token threshold. In those turns, thinking fails the prefix check against the conversation that produced it.

One is to delete the `thinking` and `redacted_thinking` blocks from those turns and leave their other blocks in place. The other is to send this on every request that includes the turns, with the `thinking-binding-controls-2026-08-01` beta header (Python):

```python
thinking={"type": "adaptive", "block_binding": {"prefix_mismatch_behavior": "drop_block"}}
```

The result is the same with either: Claude reads those turns without that thinking, and output tokens can go up.